Every time a field is added to the `Station` class in a Java weather-station dashboard, someone has to remember to edit a separate JSON description of the same shape for Claude. The two copies drift apart.

The Claude Java SDK removes the second copy. For structured outputs, where Claude replies in JSON that fits a schema, the class itself is passed to `outputConfig(Class<T>)` on the request builder:

```java
static class Station {
    public String name;
}

StructuredMessageCreateParams<Station> createParams = MessageCreateParams.builder()
    .model(Model.CLAUDE_OPUS_5_6)
    .maxTokens(2048)
    .outputConfig(Station.class)
    .addUserMessage("Extract the station name: Ridge Top, wind 12 knots.")
    .build();
```

Structured outputs support only a subset of the JSON Schema language, and the SDK generates the schema automatically so that it aligns with that subset. The same `outputConfig` call also runs a validation check on the schema it derived, and that check rejects unsupported constraints.